One edit remains on a pet-insurance quoting tool's checklist: pointing its sandboxes at the new proxy. The tool runs self-hosted Claude Managed Agents on Kubernetes, and the server's side of the egress gateway is already on.

The final step changes `cma-values.yaml`. Set `egress.mode` to `gateway`, add a `gateway` block, and leave the file's other `egress` values in place:

```yaml
egress:
  mode: gateway
  gateway:
    serviceIP: 34.118.224.53   # the address that you chose
    serverService: cma-server
    serverEgressService: cma-server-egress
    apiServerCIDRs:
      - 203.0.113.10/32        # the cluster's API endpoint
```

The values are examples. Use the gateway address chosen earlier, the two Service names from `kubectl -n cma-server get svc`, and the endpoint from `kubectl get endpoints kubernetes -n default`. An endpoint port other than 443, or network policy enforced by Amazon VPC CNI, needs further settings. Then upgrade:

```bash
helm upgrade cma kubernetes/chart --namespace cma -f cma-values.yaml --wait
```